Copying source files into the first message is how a developer at a marina-booking service has been showing an agent the code it should fix. Files get missed, and the agent keeps asking for modules it was never given.

Claude Managed Agents can place the whole project in the session container. A session resource of `type: "github_repository"` clones a GitHub repository into the container during initialization, so the code is already there before the agent begins executing. With the Python SDK, the resource is passed at session creation:

```python
import os

session = client.beta.sessions.create(
    agent=agent.id,
    environment_id=env_id,
    resources=[{
        "type": "github_repository",
        "url": "https://github.com/owner/repo",
        "authorization_token": os.environ["GITHUB_TOKEN"],
    }],
)
```

`authorization_token` is a GitHub Personal Access Token with access to the repository. The first message can then describe the bug, and the agent reads the files it needs from the clone.